**Batch requests and refusals on the Claude API**

Batch requests on the Claude API report a refusal under `result.type: "succeeded"`. The message inside has `stop_reason: "refusal"` and the same `stop_details` object as outside a batch.

```json
{ "result": { "type": "succeeded" } }
```

Batches don't accept `fallbacks`. Setting it while using a `server-side-fallback` beta makes batch creation fail with a 400 error that names the request. Without such a beta, the offending request comes back as an errored result.